**Listing chat project activity for an organization in Python**

To see activity for chat projects across an organization, request the analytics endpoint GET /v1/organizations/analytics/apps/chat/projects. Results come back as `AnalyticsProjectActivity` items inside a `SyncPageCursor`. The Anthropic Python SDK mirrors the URL in its accessor chain, going from `analytics` to `apps`, then `chat`, then `projects`, so the method to call on the SDK client is `client.organization.analytics.apps.chat.projects.list(**params)`.

```python
# GET /v1/organizations/analytics/apps/chat/projects
page = client.organization.analytics.apps.chat.projects.list(**params)
```